**Message threads: checking `system` and `tools` (Anthropic Python SDK 2.21.0)**

Message threads in the Anthropic Python SDK check the `system` and `tools` values on each turn. Version 2.21.0, released on 2026-12-14, reduced the time those checks take. It also changed the handling of an object that reports `dict` as its class without actually being one, such as a wrapping proxy or a lazy proxy. From that release, such an object was compared as a mapping, so passing an equal one on a later turn continued the thread where it had previously been refused.